**Letting measurements pick the level**

General guidance can suggest where to begin, but it cannot say how a summarizer, a code generator and a search agent will each react to spending fewer tokens. The impact depends on the type of task. For that reason, a team should run its specific use case at the candidate levels and examine performance before anything ships. Model changes matter too: Claude Sonnet 5.5 calibrates its levels differently from Claude Sonnet 5, so a fresh sweep is advised. The setting under test is the Claude API's `effort` parameter.